"Permission denied" appears every time a print shop's preflight agent tries to launch the color-checking program packaged with its instructions. The shop's engineer wrote her own code to fetch and unpack those packages onto the machine.

In Claude Managed Agents (beta), such a package is a skill, and a skill can contain executables that the agent runs directly. On a self-hosted sandbox, the worker (the process that runs the agent's tools on your host) places skills at `<workdir>/skills/<name>/`. With a working directory of `/srv/preflight` and a skill named `color-check`, that is `/srv/preflight/skills/color-check/`.

Both the `ant` CLI worker and the SDK workers keep the executable permissions recorded in the skill bundle as they extract it. Anyone who downloads skills on their own has to set those permissions themselves. She can either mark the program executable in her unpacking code or let a prebuilt worker handle the download.